A freelance developer has already defined an agent and a cloud environment for a client's transaction-review project. Nothing is running yet, and he is unsure how the two objects get joined into something he can send work to.

The missing piece in Claude Managed Agents is a session, the object that references an agent and provisions the sandbox. The Claude Cookbook's MongoDB Atlas fraud-review example creates one in the Python SDK under the `client.beta` namespace:

```python
session = client.beta.sessions.create(
    agent={"type": "agent", "id": agent.id, "version": agent.version},
    environment_id=environment.id,
    title="Fraud review",
)
```

The `agent` variable is the object returned by `client.beta.agents.create`, and `environment` is the one returned by `client.beta.environments.create`. The two references have different shapes. The agent is passed as a dict with `"type": "agent"` and both its id and its version, while the environment is passed by id alone through `environment_id`.